**Deleted a profile last week, now `ant` won't run**

*My Google login is healthy and I'm targeting Claude Models on Google Cloud (Anthropic managed). Why would a removed profile matter?*

Check whether `ANTHROPIC_PROFILE` or `--profile` still names it. The `ant` CLI stops with an error when the named configuration profile doesn't exist. A partial federation setup stops it too, meaning only some of Anthropic's federation variables are set, such as `ANTHROPIC_FEDERATION_RULE_ID` or `ANTHROPIC_IDENTITY_TOKEN_FILE`.

For this offering, the fix is to remove those settings, along with any API key or authentication token, because `ant` can otherwise use them in place of your Google Cloud settings. Read the CLI's output as well: when more than one credential is set, it prints a note that names the one it uses.